Phase 5 of the `/feature-dev` command in the Feature Development Plugin (anthropics/claude-plugins-official) is Implementation, and it opens with "**DO NOT START WITHOUT USER APPROVAL**". After waiting for explicit approval, Claude is told to read all relevant files identified in previous phases, implement following the chosen architecture, follow codebase conventions strictly, write clean and well-documented code, and update its todos as it progresses.